A developer moving from the Python or Java SDK to the Claude API Go SDK may look for one exception class for 404 and another for 429. Go offers no such set. Whatever non-2xx status the Claude API sends back, the Go client reports it through one type, and the status is carried inside the value. That one type is `*anthropic.Error`.